`CodeExecutionToolResultBlockContent` is a union type in the Claude Messages API, meaning that a value takes one of several listed forms. It has three: an error object, a result block and an encrypted result block. `CodeExecutionToolResultBlockParamContent` is the param counterpart, with three matching members.

```text
CodeExecutionToolResultBlockContent =
  CodeExecutionToolResultErrorObject
  or CodeExecutionResultBlock
  or EncryptedCodeExecutionResultBlock

CodeExecutionToolResultBlockParamContent =
  CodeExecutionToolResultErrorParam
  or CodeExecutionResultBlockParam
  or EncryptedCodeExecutionResultBlockParam
```